**Q: Can I put a cache in front of our Claude Desktop bootstrap endpoint so that it survives outages?**

Don't rely on response caching for availability. The bootstrap server authenticates each user and returns that user's Claude Desktop configuration as JSON, so its responses are per-user and carry credentials.

Add redundancy to the service itself. Run the endpoint across multiple replicas or regions behind a load balancer. If your configuration data lives in a database, add a read replica of that store, which improves availability without caching any responses.